The private key exists on the host, but a community-theater box-office developer hasn't yet made it visible to the container that should sign the agents' tokens. The stack runs on Docker Compose.

Self-hosted Claude Managed Agents needs two changes here so that the server can use its agent identity key. If the extracted archive has a `compose` directory, move the key's directory into it:

```bash
mv agent-identity compose/agent-identity
```

Next, open `docker-compose.yml` and find the `cma-server` service. Delete its `volumes: *server_mounts` line and uncomment the `volumes:` block below it. After that swap, the service no longer reads the `x-server-mounts` list, so any change made to the list has to be repeated in the uncommented block. One step follows: run `sudo chown -R root:root agent-identity` in the directory that holds it, except on Docker Desktop on macOS or rootless Docker.